**How to inspect an agent's tools with `anthropic_beta_bedrock_agent`**

These steps read the tool setup of a Managed Agents agent on Amazon Bedrock through the Anthropic Terraform provider, which is beta pre-release software.

1. Declare the data source with the agent's identifier and output its `tools` list.

```hcl
variable "agent_id" {
  type = string
}

data "anthropic_beta_bedrock_agent" "example" {
  agent_id = var.agent_id
}

output "tools" {
  value = data.anthropic_beta_bedrock_agent.example.tools
}
```

2. Find the toolset of interest. The nested schema of `tools` has four read-only attributes: `agent_toolset_20260401`, `custom`, `mcp_toolset` and `memory_toolset_20261030`.

3. Open `agent_toolset_20260401`. It has two parts. One is `default_config`, the resolved default configuration for agent tools. The other is `configs`, a list of configurations for individual tools.

4. Look in `configs` for the tool by name. Eight are covered: `bash`, `edit`, `glob`, `grep`, `read`, `web_fetch`, `web_search` and `write`.

5. For `bash` or `edit`, read two attributes. The Boolean `enabled` is the first, and `permission_policy`, the permission policy for tool execution, is the second.

6. Check the policy itself. The `permission_policy` of `bash` contains the nested attributes `always_allow`, `always_ask` and `auto`, and the provider's reference documentation shows no fields within them.

Every value found this way is read-only, and the `tools` list comes back with every default filled in.